**For OAuth on a Claude connector, do I need to serve both the OAuth and the OpenID well-known endpoints?**

Only one of those two is required. For OAuth discovery on a Claude MCP connector, confirm two things:

- `/.well-known/oauth-protected-resource`, the protected resource metadata, returns `200` with valid JSON.
- Either `/.well-known/oauth-authorization-server` or `/.well-known/openid-configuration`, the authorization server metadata, also returns `200` with valid JSON.

So an authorization server that answers only `/.well-known/openid-configuration` passes the second check, and one that answers only `/.well-known/oauth-authorization-server` passes as well. The protected resource endpoint is separate and still has to work. These checks make up the discovery metadata step of the connector diagnostic checklist, which you should run before reporting a problem to Anthropic.